On Amazon Bedrock, `auto` is what a Claude Managed Agents (beta) agent toolset or MCP toolset receives when a request sends it with no permission policy. Under `auto`, the server determines whether to allow a call, deny it or ask the developer. Where `auto` isn't available, the toolset gets `always_ask`, which makes each call wait for approval. These Bedrock defaults differ from the general API defaults of `always_allow` for the agent toolset and `always_ask` for MCP toolsets.